**Deleting a Claude Code group configuration or the catch-all**

Deleting a group configuration in Claude Code server-managed settings is permanent, and so is deleting the catch-all. A group configuration holds the settings for one group of members on an Enterprise plan, and the catch-all (shown as **Everyone else**) holds them for members who match no group configuration. The version menu can bring back earlier versions of a configuration, but neither kind can be restored after deletion. An Owner or Primary Owner should copy the configuration's settings before deleting it.